**Credential error details objects in the Claude API Beta reference**

Seven error details objects whose names begin with `BetaCredential` are defined in the Claude API's Beta reference. Each one has an `error_code` field fixed to a single credential-related code:

- `BetaCredentialAlreadyExistsErrorDetails`: `credential_already_exists`
- `BetaCredentialAuthRequiredErrorDetails`: `credential_auth_required`
- `BetaCredentialHostInUseErrorDetails`: `credential_host_in_use`
- `BetaCredentialHostNotAllowedErrorDetails`: `credential_host_not_allowed`
- `BetaCredentialHostRestrictedErrorDetails`: `credential_host_restricted`
- `BetaCredentialLimitExceededErrorDetails`: `credential_limit_exceeded`
- `BetaCredentialReadOnlyErrorDetails`: `credential_read_only`